The conversation history of a multi-tool Claude API exchange has four kinds of entries. It opens with the user message that holds the request. An assistant message follows, containing both text blocks and tool use blocks, which are Claude's requests to run a tool. Tool result messages carry back what the tools returned, and follow-up assistant messages continue the exchange. In the reminder example from the Claude Academy course "Building with the Claude API", one tool result reads "Monday, June 27, 2050 12:00:00 AM".